A people operations lead at a growing engineering firm has lost track of a leave request buried in a long email thread. New-hire checklists and review cycles are scattered across inboxes in the same way, and nobody can easily tell which step comes next.

HR and people operations is a use described in the Claude Marketplace listing for Base44, an app-building platform powered by Claude. The listing says that teams can replace the email chains behind onboarding, performance reviews and time-off approvals with structured workflows. HR then runs the full process in one place, from request to completion. For this lead, a time-off request would travel through a workflow that her team builds in Base44, and onboarding and performance reviews could be set up as structured workflows too, without handing the work to a developer.